**Resetting `container` with `thread.update()` before a retry**

`thread.update()` should change the `container` param before certain retries on a message thread (beta) in the Anthropic TypeScript SDK. After an automatic resume fails, or after you leave its stream, the thread keeps that call's container and a retry starts the call over. If the call itself started that container, set `container` to `null` before trying again. If the container has skills, set it to just `{ skills: [...] }` instead.